**The `project` option and the order of project ID sources**

`project` sets the Google Cloud project ID when you create the beta SDK client for Claude Models on Google Cloud (Anthropic managed). It is `Project` in Go, `.project()` in Java and Rust, and `GoogleCloudClientOptions.Project` in C#. A passed value ranks first. After it come `ANTHROPIC_GOOGLE_CLOUD_PROJECT`, then `GOOGLE_CLOUD_PROJECT`, and finally the project reported by Application Default Credentials, provided the credential type carries one.

```python
from anthropic import AnthropicGoogleCloud

client = AnthropicGoogleCloud(project="my-project-id")
```